`not_configured` and `pending` are two region statuses of the `storage` control in the Claude API's beta Google-managed data controls for Claude on Google Cloud's Agent Platform. `not_configured` means no bucket is set for the region. `pending` means the region is verifying the configured bucket, and it includes `failed_checks`, the checks that the latest reported verification attempt failed. That array is empty when none has failed.

```json
{
  "type": "pending",
  "effective_bucket": null,
  "failed_checks": []
}
```